**Can an organization-wide setting make a Claude Tag API 503 permanent? I always treated 503 as a blip.**

Yes, one can. A `503` is usually temporary, but an organization that stores data outside the US gets one whenever it adds a repository or plugin to a Claude Tag Bundle. The same happens when it adds or updates a credential or a domain entry in a Bundle.

If a request that adds or updates something in a Bundle keeps returning `503`, stop retrying. Ask your Anthropic account team whether your organization stores data outside the US. The Claude Tag API is in beta and is available to Claude Enterprise organizations only.